**`.env.local` and the Claude API key**

A `.env.local` file is an environment file, a place for values that are kept apart from a project's source code. For a project that calls the Claude API, it is where the API key from platform.claude.com should be stored. Keeping the key there means it stays out of version control. The alternative to avoid is hardcoding the key in a source file, because that is how keys end up leaked on GitHub.